Targeting exactly two Claude Code tools from one hook needs no regular expression: list their names with a pipe or a comma, as in `Edit|Write` or `Edit, Write`. Limiting a hook to a single agent type works the same way, with a plain name such as `code-reviewer`. For calls to the Bash tool, plus Monitor commands when the event is `PreToolUse` or `PermissionRequest`, the matcher is simply `Bash`.

```json
{
  "hooks": {
    "PreToolUse": [
      {
        "matcher": "Bash",
        "hooks": [
          { "type": "command", "command": "/path/to/check.sh" }
        ]
      }
    ]
  }
}
```